A product manager already has an AI translation setup that works and hesitates to switch models. He asks what a company gained by making such a move.

The manga startup Orange migrated to Claude 3.5 Sonnet, and Anthropic's case study says the change brought significant improvements. Rei Kuroda, Orange's VP of Studio Localization/Head of International Business, put it this way: "It's now faster and cheaper, provides more concise expressions, closer to the style of manga." That covers speed, cost and a tighter style suited to the medium. A further gain came from Claude 3.5 Sonnet's ability to process images directly, which streamlined Orange's workflow by eliminating intermediate steps. The manager should read these as Orange's experience with Claude 3.5 Sonnet on manga.